**Q: How much time does low effort actually save on Opus 5.5, and what does high cost me?**

The Claude Cookbook's latency eval (November 2, 2026) measured both against medium, the Opus 5.5 default, on a claims desk agent. Effort sets how many tokens the model spends on thinking, text and tool calls. At low effort, median latency (p50) fell a significant 13%, from 6.2s to 5.3s, with no significant change in 90th-percentile latency (p90) or accuracy. At high effort, p50 rose 7% and p90 rose 12%, both significant, while accuracy didn't change significantly. For tasks of that complexity, medium might have been more than needed. Harder workloads can differ, and a lower effort may still fail a tougher request that an eval never included.